**`.npmrc`, `.envrc` and Claude Code usage data**

`.npmrc` and `.envrc` are examples of files that Claude Code used to open for usage data. It did so to see whether a repository used a private package registry or a secrets manager. Claude Code 2.1.359, released January 5, 2027, ended that practice and no longer opened such files for this purpose.